A developer of a tutoring app logs which school triggered each call to the Claude API, but those logs live only on her servers. Anthropic can't tell one school's requests from another's.

Claude Platform solves this with user profiles, records that let Anthropic attribute API traffic to individual end customers. The work happens in the code that serves the schools and has four steps:

1. Create a user profile for each school with `POST /v1/user_profiles`.
2. Keep the ID from the response. It is opaque and starts with `uprof_`, as in `uprof_011CZkZCu8hGbp5mYRQgUmz9`.
3. Send that ID on every request the app makes for that school.
4. Check that the school's requests actually carry the ID.

With attribution in place, a restriction or ban from Anthropic can apply to one school's user profile instead of the developer's entire organization.